Waiting time can add up when a ticket about a duplicate charge is first labeled "Billing Questions" by one Claude classifier and then refined to Payment Processing by another. A design with classifiers at each level of an intent tree carries this latency risk, since several classifiers are involved where a flat design would use one. A developer who wants the hierarchy anyway should look at model speed: for this approach, Anthropic recommends the fastest model, which is Haiku.